**Entra refuses an MCP server URL on an unverified domain**

An MCP server for a Claude connector may live on a vendor's hostname or `*.azurewebsites.net`, domains the Microsoft Entra tenant hasn't verified. By default, Entra won't accept such a URL as an Application ID URI on an API registration that issues v1.0 access tokens. Moving to v2.0 removes the obstacle but alters the tokens of every app calling that API, so each service that validates them, the MCP server included no matter who operates it, must be checked beforehand. The change is made under **Manifest** and saved with **Save** before the URL is added, using `requestedAccessTokenVersion`:

```json
"api": {
  "requestedAccessTokenVersion": 2
}
```